**Tool output counts as untrusted input**

Tool output in Claude Managed Agents with async tools (beta, header `managed-agents-2026-04-01`) should be handled as untrusted. A result can contain text you don't control, for instance a ticket, an email, or a fetched page. Since the agent calls these tools from scripts, a script can hand that text on to the agent. An attacker able to influence the text might use it to try to redirect the agent, an attack known as indirect prompt injection.